Better judgment and cheaper intelligence are the two model advancements that Anthropic credited, in November 2026, with largely driving renewed interest in stateful, proactive agents that run indefinitely. By judgment, Anthropic meant that the newest models at the time more reliably understood what a user intended and when to check in. On price, it said long-horizon tasks gained the most, citing Opus 5.5 against Opus 5. This explanation for the resurgence appears in "Building always-on agents," the Claude Platform guide published November 13, 2026.